**Q: If I diff the Claude API's programmatic tool calling models against Microsoft Foundry's, what shows up?**

One entry: Claude Mythos Preview. For programmatic tool calling, where Claude calls your tools from code in a code execution container, the Claude API lists 19 models, and Microsoft Foundry (hosted on Anthropic) lists the same ones minus Mythos Preview. You get an identical result when you compare the Claude API with Claude Models on Google Cloud (Anthropic managed). Claude Platform on AWS leaves out Mythos Preview as well, along with Mythos 5.2, 5.1, and 5. A workflow that combines Mythos Preview with this feature therefore belongs on the Messages API of the Claude API, the one platform whose list includes that model.